Too many choices in an Agent Skill's instructions on Claude Platform form an anti-pattern: multiple approaches should not be presented unless necessary. Listing "pypdf, or pdfplumber, or PyMuPDF, or pdf2image" is confusing. The better form gives one default and an escape hatch, which is an alternative for a specific case:

````markdown
Use pdfplumber for text extraction:
```python
import pdfplumber
```

For scanned PDFs requiring OCR, use pdf2image with pytesseract instead.
````